**How to get shorter answers from Claude Sonnet 5.6**

Suppose you are building a help widget on the Claude API with Claude Sonnet 5.6 (`claude-sonnet-5-6`), and the widget has room for only a few lines. Like the other current Claude models, Claude Sonnet 5.6 writes engaging responses. That style serves applications where people expect a rich, human-like exchange, but your widget needs something tighter. Prompt engineering, meaning deliberate wording of the instructions you give the model, is the way to guide it toward the length you want.

1. **Decide on the target.** Work out what fits in the widget, such as two or three sentences.

2. **State the length in the prompt.** An example instruction:

```text
Answer the customer's question in three sentences or fewer.
```

3. **Try it in the Claude Console.** The Console, at https://platform.claude.com/, lets you craft and test prompts directly in your browser. Run several realistic customer questions and read the answers.

4. **Revise the wording.** If the answers still run long, or if they now drop something important, change the instruction and test again.

5. **Consult the Prompting best practices guide.** Anthropic's guide has general prompting advice as well as advice specific to individual models, so look for both kinds while you refine the instruction.

Once the answers fit, move the tested prompt into your application's requests.